# Annotated shell session: from `helm install` to a matching hostname

These commands finish a new GKE install of self-hosted Claude Managed Agents and prove that a session ran in its own sandbox pod. Installs whose server values file sets `earlierNames: true` use different object and command names.

The operator's `cma-values.yaml`, where `egress.cmaServer` opens the path to the servers:

```yaml
platform: gke
release: 1.2.3
image:
  registry: us-docker.pkg.dev/my-project/cma
egress:
  mode: publicInternet   # sandbox code can send any readable data to the internet
  clusterCIDRs:
    - 203.0.113.10/32
  cmaServer:
    pods:
      namespace: cma-server
      matchLabels:
        anthropic.com/role: server
    port: 8400
```

```bash
helm install cma kubernetes/chart --namespace cma -f cma-values.yaml --wait
kubectl -n cma-server port-forward --address 127.0.0.1 svc/cma-server 8400:8400
```

*Note:* the forward fails when another program holds port 8400. Free the port and retry before going on, because that program could read keys sent to it.

In another terminal:

```bash
export ANTHROPIC_BASE_URL=http://127.0.0.1:8400
export ANTHROPIC_API_KEY=$(kubectl -n cma-server get secret cma-server-keys -o jsonpath='{.data.CMA_SERVER__API_KEY}' | base64 -d)
```

*Note:* the URL uses `127.0.0.1`, never `localhost`. The key that the `ant` CLI sends here is the server API key, stored in the `cma-server-keys` Secret.

The operator then creates an agent and starts a session as in the quickstart, but names the environment `default`, which the charts create, instead of `compose-sandbox`. The agent runs `hostname` and reports the result.

```bash
kubectl -n cma get pods
```

*Note:* a pod with that name appears beside the dispatcher's. By default it goes away about 5 minutes after the agent's turn ends, so if it is absent, have the agent run `hostname` once more.